"Which password do I use?" asks a contractor joining a garden-design app. He has been trying his work email address to get into the team's Anthropic organization, and he gets nowhere.

The app uses Claude Models on Google Cloud (Anthropic managed), where an email address can't be used to sign in to the Anthropic organization. The way in starts in the Google Cloud console: go to the Claude page and click **Open Claude Console**. Google Cloud checks the person's IAM access and then redirects the browser to `platform.claude.com`, signed in to the organization.

Google Cloud IAM decides who gets through. Three predefined roles exist, `roles/claude.viewer`, `roles/claude.user` and `roles/claude.admin`, and only `roles/claude.admin` on the project lets someone open the Claude Console. The contractor holds `roles/claude.user`, which lets him send messages from code. To use the Claude Console, he needs the admin role granted on the project.